A two-person team behind a meal-planning service wants new customers to create accounts with the Claude login they already have, and the founder asks whether the launch date can depend on it. The capability, signing in with Claude, is a Beta Service. That means prerelease software, provided under the team's agreement with Anthropic (the Commercial Terms of Service, for example) together with the Service Specific Terms.

Two practical consequences belong in the launch plan. First, endpoints, parameters, and behavior can change while the beta lasts, so an integration that works today could need rework. Second, the service might not be suitable for production use. The founder should read both sets of terms and weigh those conditions before making sign-up with Claude part of the release.